**Sending each request to the right internal server**

A publishing company runs two internal tools, one for documents and one for search. Amara, its systems administrator, wants Claude's requests to land on the correct one.

MCP Tunnels (private beta) handles this with the MCP Gateway, the Anthropic-provided component that routes requests to MCP servers by subdomain. In a Docker Compose deployment, Amara creates `config/mcp-gateway.yaml`:

```yaml
listen_addr: ":8080"
log_level: info
shutdown_timeout: 30s
tunnel_domain: abcd1234.tunnel.anthropic.com
tls:
  cert_file: /data/tls.crt
  key_file: /data/tls.key
routes:
  docs: http://docs-mcp.internal:8080
  search: http://search-mcp.internal:8080
upstream:
  allowed_ips:
    - 10.0.0.0/8
```

She replaces the example domain and routes with her own. Because `tunnel_domain` is set, the keys under `routes` are subdomain prefixes, and `upstream.allowed_ips` lists the CIDR ranges that the gateway may connect to.

Cloudflare's tunnel agent, cloudflared, needs its own file, `config/cloudflared-config.yaml`, with an ingress entry that points at the gateway:

```yaml
ingress:
  - service: http://mcp-gateway:8080
```